**I assumed every request in a Linked billing integration has to use the beta client. Is that true even when my company pays?**

No. In Linked billing, the beta feature of Claude Platform OAuth apps for charging Claude API usage to a customer's organization, the `user-profiles-billing-2026-10-01` beta header is required only when a request sends `billing_policy`. If you pay and leave that field out, the header is optional. With the Python SDK, the regular `client.messages.create` method works, and `user_profile_id` sets the `anthropic-user-profile-id` header for the customer:

```python
import anthropic

client = anthropic.Anthropic()

message = client.messages.create(
    model="claude-opus-5-6",
    max_tokens=1024,
    messages=[{"role": "user", "content": "Hello, Claude"}],
    user_profile_id="uprof_01HV9Z",
)
```

This form is refused if Anthropic has limited your organization to billing customers.